ga4-property-audit is a skill in the Claude marketplace plugin Google Analytics Skills by PaidSync.ai. It audits a Google Analytics 4 (GA4) property end to end. The areas it covers include property settings, data streams, enhanced measurement and data retention, along with key events, custom dimensions, the Google Ads link and internal traffic.